**Q: A teammate deleted the `apiKey` line from our `new Anthropic(...)` call in a TypeScript service. I told him the key always has to be passed in by hand or nothing will authenticate. Who's right?**

Your teammate is, provided the `ANTHROPIC_API_KEY` environment variable is set where the service runs. In the Anthropic SDK for TypeScript, the client's `apiKey` option defaults to `process.env['ANTHROPIC_API_KEY']`. This explicit form only repeats the default:

```js
import Anthropic from '@anthropic-ai/sdk';

const client = new Anthropic({
  apiKey: process.env['ANTHROPIC_API_KEY'], // the default, can be omitted
});
```

Removing that line leaves the client using the same key. Check that the variable's name is exactly `ANTHROPIC_API_KEY`, since that is the one the default reads. A key kept under another name needs to be passed through `apiKey`.